Attributing Claude Code activity to someone requires handling two kinds of identity in the Claude Code Analytics API. Some records name a person by `email_address`, and those have the type `user_actor`. Other records name an API key by `api_key_name`, and those have the type `api_actor`. A report that reads only email addresses will fail to label the key-based usage. Both shapes appear in the same place, the record's `actor` object.